**What restarts at a threshold compaction block**

Threshold compaction, a server-side Claude API feature, leaves a compaction block in the conversation, and that block resets only part of the preserved-thinking check. On models such as Claude Sonnet 5.5, the check covers three inputs: the top-level `system` prompt, the `tools` set, and the `messages` before each thinking block. After the compaction block, checking of `messages` starts over. Checking of `system` and `tools` does not restart; both remain checked across the compaction.